While adding a second Google Cloud identity for the finance team's reports, Priyanka, an organization Owner, got a message that a connection "already covers" `storage.googleapis.com` "in this bundle."

The message comes from Claude Tag's **Connect a Google Cloud identity** dialog, in the **Cloud roles** section of the **Federated agent access** page. Each connection goes into a bundle and lists the Google API hosts Claude calls under **Allowed hosts**. The message means another Google Cloud connection in the bundle she chose already has that host under **Allowed hosts**, so Claude would never use her new connection for it.

There are two fixes. Priyanka can remove the shared host, or she can choose another bundle for the new connection. Connecting an identity requires an organization Owner or an admin with full Claude Tag management permission.